`--drain-wait-sec <n>` (variable `SELF_HOSTED_RUNNER_DRAIN_WAIT_MS`, default `0`) gives sessions time to finish when a Claude Code self-hosted runner drains. The drain starts on `SIGTERM` unless `--defer-shutdown-max-min` is set. From then, the runner waits up to N seconds for each session's in-flight turn and background tasks before terminating the child process. A background task that has just finished still counts as running until the follow-up turn that reads its result starts, for at most the `SELF_HOSTED_RUNNER_BG_RESULT_GRACE_MS` window. Raise the host's stop timeout as well. Self-hosted environments are in public beta on Team and Enterprise plans.